The scope of an environment service key (`ANTHROPIC_ENVIRONMENT_KEY`) in Claude Managed Agents (beta) is one environment's work queue. In a shared self-hosted environment, that means the key reaches every session. If your sandbox runs untrusted code, consider provisioning a separate workspace and environment for each trust boundary, such as each user, so a key reaches only that boundary's sessions. On Claude Models on Google Cloud (Anthropic managed), separate workspaces in one project don't limit the worker's reach, so use a separate project for each untrusted workload.